A QA tester follows a setup guide, runs a connectivity command inside an agent container, and gets an error and a failing exit code. He is about to file a bug.

In the Kubernetes tier of the Claude Agent SDK hosting cookbook, that failure is the passing result. The egress-lockdown test opens a socket from an agent pod to an outside host:

```bash
kubectl -n claude-agent exec "$AGENT_POD" -- python3 -c \
  "import socket; socket.setdefaulttimeout(5); socket.create_connection(('example.com',443)); print('REACHED — policy NOT enforcing')"
```

Here `AGENT_POD` holds the name of an agent pod. The expected outcome is `OSError: [Errno 101] Network is unreachable`, or a timeout, together with a non-zero exit. It fails because Calico drops the route to anything except the egress proxy.

The positive control shows that the permitted path is open. It is the earlier curl that posted a prompt to the gateway at `/sessions/demo/messages` and returned model output.